**`latest_version_id` as a companion to `updated_at`**

`latest_version_id` names a plugin's newest version in the Claude Enterprise Plugins API, and comparing it with the previous run's value reveals a waiting version, one that is stored and not yet served. The comparison is needed because such a version moves `updated_at` when it becomes the served version, but not necessarily when it is stored. `updated_at` normally reflects new content or a new served version. It also stays put when only `content_scan` changes, as with a verdict that arrives later.